**Q: I clicked through a bunch of Console screens for Linked billing and lost track. How do I know my app is fully set up?**

Check for five things. A complete OAuth app for Linked billing (the Claude API beta in which customers pay for usage through their own Claude organization) has:

1. A **client ID**, the app's public identifier.
2. **Client authentication**, which proves that requests to `auth.claude.com` come from your app.
3. An **operator service account**, the non-human account in your organization that can bill linked customers.
4. A **default workspace**, where requests using a customer's own access token run.
5. Your decision on **whether to get refresh tokens**.

The first four are things the app has, and the fifth is a choice you make during setup.